A newly hired employment lawyer at a hospital system wonders how an automated review of a firing would know her employer's own severance habits and the states where its staff work.

The answer is a configuration file. The termination-review skill in the employment-legal plugin (Anthropic's anthropics/claude-for-legal repository) tells Claude to begin by loading:

```
~/.claude/plugins/config/claude-for-legal/employment-legal/CLAUDE.md
```

From it Claude takes the termination review triggers, the high-risk flags, the severance practice and the jurisdiction rules. The skill then has Claude walk the checklist and check every high-risk flag, meaning each warning sign that a termination could draw a claim. After that, Claude is to determine final pay timing for the employee's jurisdiction and handle severance and release if they apply.